**What was "output comparison mode" in the Anthropic Developer Console? Saw it in an old changelog and assumed it compared costs.**

It compared responses. The output comparison mode was added to the Developer Console on July 9, 2024, and it let a developer view the outputs from different prompts side by side. Someone with a short and a detailed version of a translation prompt, for instance, could look at what each one produced next to the other and judge which worked better.

Cost information was covered by a different release. The Developer Console's Usage and Cost tabs, introduced on June 27, 2024, showed API usage and billing broken down by dollar amount, token count, and API keys.